A catering-order assistant can operate the kitchen's desktop software, though it rarely must. Its developer marked every one of those abilities as load-later and is reviewing what else the request needs before shipping.

Two changes follow when every enabled member of a client toolset (`computer_toolset_20260801` here, and equally `browser_toolset_20260801`) has `defer_loading` in `configs`.

First, something has to bring the toolset in. Only a tool search tool that isn't itself deferred can surface it, so the same Messages API request must declare one, either `tool_search_tool_regex_20251119` or `tool_search_tool_bm25_20251119`.

Second, the prompt-cache breakpoint moves. Deferred definitions are not part of the cached prefix, so `cache_control` should not be placed on a toolset entry whose members defer. The developer sets it on a non-deferred tool instead, such as the assistant's own menu-lookup tool.